A freight-quoting company calls Claude through one cloud provider in Europe and another in North America. Its developers want to know whether the check for declined requests, a 200 response with `stop_reason: "refusal"`, can be written once for both deployments.

Refusal responses are stable on the Claude API, Amazon Bedrock, Amazon Bedrock (bedrock-runtime), Claude Platform on AWS, Claude Models on Google Cloud (both Anthropic managed and Google managed), and Microsoft Foundry. A pairing such as Amazon Bedrock and Microsoft Foundry is therefore covered on both sides.

The model matters as well. The supported models are `claude-fable-5-2`, `claude-mythos-5-2`, `claude-fable-5-1`, `claude-mythos-5-1`, `claude-fable-5`, `claude-mythos-5`, `claude-opus-5-6`, `claude-opus-5-5`, `claude-opus-5`, `claude-sonnet-5-6`, `claude-sonnet-5-5`, and `claude-haiku-5-5`. The team should confirm that each deployment's model is on that list.